**Q: Am I right that looking up a Grafana datasource by name is deprecated and I should use its UID?**

That's correct. The grafana-api skill in Anthropic's claude-tag-plugins repository marks `GET /api/datasources/name/{name}` as deprecated and prefers `GET /api/datasources/uid/{uid}`, which returns one datasource. If you still call the name-based path, URL-encode the name. To learn a datasource's UID, call `GET /api/datasources`, which lists all datasources and needs datasource read permission. Each entry in that list has `uid`, `name`, `type`, `url` and `isDefault`, so you can match on `name` and take the `uid` from the same entry.